**Q: We track one accuracy score for our Claude support chatbot and it looks great. Enough to sign off on the prompts?**

A single number covers only part of the job. Readiness for production is determined by evaluating the chatbot through a systematic process that combines quantitative and qualitative methods, so pair your measurements with qualitative assessment of how the bot performs.

The evaluation should also rest on the success criteria that you defined for the chatbot. A strong empirical evaluation built on those criteria is what allows you to optimize the prompts. Plan for some iteration as well, since prompting often requires testing and optimization before it is production ready.